**Worked example: where a span goes and how much content it carries**

Suppose the `anthropic_telemetry_destinations` data source of the Anthropic Terraform provider returns two telemetry destinations, which are registered OTLP/HTTP endpoints that receive exported spans. The URLs and the byte limit below are illustrative.

| Attribute | Destination A | Destination B |
|---|---|---|
| `endpoint_url` | `https://a.example.com` | `https://b.example.com` |
| `traces.endpoint_url` | `null` | `https://b.example.com/spans` |
| `traces.content_mode` | "content" | "metadata_only" |
| `traces.max_content_bytes` | `null` | 4096 |

*Delivery address.* The attribute `traces.endpoint_url` is the full URL that the API posts traces to, reported exactly as registered. Destination A has none, so the value is `null` and the API appends `/v1/traces` to the top-level `endpoint_url`. Its traces go to `https://a.example.com/v1/traces`. Destination B has its own trace URL, so the API posts to `https://b.example.com/spans` and does not append the per-signal path.

*Size limit.* The attribute `traces.max_content_bytes` is the most bytes of content that one exported span can contain. Content here has a defined meaning: model prompts and responses, and tool inputs and outputs. For destination A the value is `null`, which means that only the API's maximum applies.

*A limit that is stored but not yet active.* Destination B reports 4096 even though its mode is `metadata_only`. A destination in that mode keeps its `max_content_bytes` value, and the limit applies once `content_mode` is `content`. After such a change, a span for destination B with 10,000 bytes of prompt, response or tool content would be shortened by the API to 4096 bytes of content before the span is delivered.